The `code_execution_20260521` tool type is the newest of three current versions of the Claude API code execution tool. Its runtime is the one that `code_execution_20260120` uses. What changes is the tool description that Claude reads: it states the 90-second wall-clock limit on each Python cell in programmatic tool calling, where sandboxed code calls the request's other tools. Knowing the limit lets Claude budget cells that take a long time. Claude Haiku 4.5 accepts this type but has no programmatic tool calling.